A gap in recorded activity events can't be filled in later on Claude Models on Google Cloud (Anthropic managed). Nothing is recorded during any stretch when the Compliance API is off, and switching it on doesn't bring back the missed events. The control for this behavior is in the Claude Console at `platform.claude.com/data-controls/compliance`. On that page, the toggle labeled **Compliance API** changes the setting for the Anthropic organization created during account setup.